Two prompt edits to a Claude app were each predicted to remove duplicate lookups. The first cut tool calls as expected but cost the same as the incumbent, so it didn't bite. The second lowered cost with no drop in tool calls, leaving an unexplained confound that will not hold up in production. An eval-driven cost-reduction search rejects both under its adoption gates, as a cost tie with the right mechanism and a cost win with the wrong mechanism.